After several rounds of prompt edits, one case in a Claude app's eval has never passed. Adding yet another instruction aimed at it is the wrong next move, because the repeated failure may come from how the output is scored. The developer first examines whether the scoring is right for that case, a step called auditing the grader, and writes more prompt text only afterward.